The sample report `hiring_decision.md`, from the chief of staff agent example in anthropics/claude-cookbooks, compares four alternatives to hiring three US senior engineers at once at the made-up company TechStart Inc. Each alternative receives a recommendation score out of 10: staggered hiring gets 9/10, contractors 6/10, mixed seniority (2 senior + 2 junior) 7/10, and an offshore/nearshore team 7/10. A cost-benefit summary table then sets the options side by side on monthly cost, 12-month total, runway impact, velocity and risk. All of the figures are sample data.